A host that already runs its workload elsewhere may want the HTTP proxy from the Anthropic Sandbox Runtime (srt) without having srt wrap and sandbox a child command. The standalone form for that case is `srt proxy`. A single-file alternative, the `srt-proxy` executable, comes from running `bun run build:srt-proxy`. For its flags and invocation, for the protocol it uses with the external decider process that approves requests, and for its security model, the repository's reference is `docs/srt-proxy.md`.